**Did Anthropic change something about how Claude guesses task duration? I heard there was an announcement.**

Yes. Anthropic posted an entry titled "Better time estimates in Claude Opus 5.6 and Claude Sonnet 5.6" to the claude.com changelog on December 21, 2026. It covers two models, Claude Opus 5.6 and Claude Sonnet 5.6, and said that both now gave more realistic estimates of how long their own work would take. The estimates in question are the model's predictions about its own tasks, meaning how much time it expects to need to finish them. The changelog entry was filed under the Engineering department and the API account type.